The default request timeout built into the MCP SDK decides when a stuck MCP call fails on a TypeScript self-hosted worker for Claude Managed Agents (beta). It applies when the worker wraps an MCP server and the MCP client was given no timeout of its own. In that case a hung call is converted into an error tool result after about a minute. The figure is approximate, and it comes from the MCP SDK rather than from a limit in the worker.